**Q: I have an MCP server running. Do I really have to write my own MCP client before I can use it with the Claude API?**

You don't. The MCP connector is a feature that lets API users connect to Model Context Protocol (MCP) servers directly from the Messages API, with no MCP client to build. MCP is the open protocol that standardizes how applications supply context to language models, and the connector gives you a route to MCP-compatible tools and services through the Claude API. It supports features such as tool calling. Keep in mind that the MCP connector is available in beta.